Where deals are lost, which objections keep coming up and what wins are questions that Anthropic's sales plugin answers by finding patterns across recently closed deals. The plugin lives in the anthropics/knowledge-work-plugins repository, is built primarily for Cowork and also works in Claude Code. Its skill for this look back at closed business is called `win-loss-review`.